**Newbie question: my outcome ended with `max_iterations_reached`. I'd love to ask the agent what it struggled with. Do I need to spin up another session for that?**

Stay in the one you have. In Claude Managed Agents (beta), a session is reusable after an outcome (a goal graded against a rubric) reaches a terminal result: `satisfied`, `max_iterations_reached`, `failed` or `interrupted`.

You can continue conversationally by sending your question as a `user.message`, or start fresh work with another `user.define_outcome`, perhaps using a sharper rubric. With `max_iterations_reached`, no further grader cycles run, but the agent may run one final revision before the session becomes `idle`.